Defining which tasks a large-scale project needs, splitting them along the right boundaries, and deciding their sequence and how they chain together are all direction-setting duties. Hyosup Bae said that once strategy and direction are set correctly, "the details are then refined to fit the on-site situation and the nature of each individual task." With Claude Code in use, these duties became the center of the job for senior engineers at LG CNS.